**Managing Claude Tag in Slack from code**

An administrator who wants to manage Claude Tag in Slack programmatically needs two things: a Claude Enterprise organization, and the beta interface offered to that kind of organization alone. Having a Claude Platform organization, workspaces, or API usage does not bear on it, and neither does the Claude Console, because Claude Tag belongs to claude.ai. The interface that does this job is called the Claude Tag API.